**Q: The TRES swap repricing formula divides by total inflow tokens. What happens if that's zero, and what about rounding pennies?**

Both cases are covered in the tres-asc845-swap-reprice-skill of the TRES Finance plugin for Claude Code. Normally the skill spreads the difference between outflow fiat and inflow fiat across the inflows by their share of `totalInflowTokens`, the sum of the inflows' token amounts. If `totalInflowTokens == 0`, it distributes the difference equally across the inflows instead. For rounding, the last inflow in the group receives the remainder. That final leg absorbs whatever rounding has left over, so the repriced inflows match the outflows exactly.